Cutting report preparation from weeks to hours is the kind of time saving and productivity gain that counts as an efficiency measure for an AI pilot. Error rates, first-pass approval rates and data extraction accuracy belong under quality. Session frequency across teams, feature use and daily active users fall under adoption. These groupings come from the success metrics that Anthropic recommends in its Enterprise AI Transformation Guide for Life Sciences.